Halfway through a branch switch that Claude Code ran for him, Femi saw Git print `unable to unlink old`. He's now on the new branch, but one file still has its previous contents.

Femi has Bash sandboxing on, so Claude's shell commands run in a sandbox that limits where they can write. During a merge or checkout, the sandbox blocked Git from replacing a file, such as one at a protected path. In that case Git can print the message, switch branches anyway, and leave the blocked file unchanged.

To recover, he opens a terminal outside Claude Code. There he checks for partially updated files and then for stashed changes:

```bash
git status
git stash list
```

He then finishes the merge or checkout in that same terminal.